**Telling an expired session token from a signature problem in Claude Tag**

A session token that is missing or expired calls for rotating three fields on the Claude Tag custom connector: the session token itself, the access key ID, and the secret access key. On a connector with the **AWS SigV4** credential type, this problem doesn't show up as `SignatureDoesNotMatch`. AWS instead rejects the request with a token error such as `InvalidClientTokenId`.